**Test conditions for Claude's Global-MMLU results**

Every published Global-MMLU multilingual score for Claude was produced under the same settings: adaptive thinking with the effort level at `max`. Two kinds of questions are left out of the scores, namely those that safety classifiers blocked and those that went unanswered. The exclusions are limited, reaching at most 1.7 percent of the questions for any single score. The models reported are Claude Fable 5.2, Claude Opus 5.6, Claude Sonnet 5.6 and Claude Haiku 5.5.